**`invocation_count` and `plugin_name` in Get Plugin Usage**

`invocation_count` and `plugin_name` are two fields on every row of the Claude API's beta Get Plugin Usage response (`GET /v1/organizations/analytics/plugins`). `plugin_name` is a string holding the plugin's name, and `invocation_count` is the number of plugin invocations on the requested day. Two names need care: `third-party` is an aggregate bucket for activity reported without a plugin name, and `anthropic-skills` is usually not a plugin that members installed.